**Shared pages and their limits in the knowledge-wiki quickstart**

In the knowledge-wiki quickstart of the anthropics/claude-quickstarts repository, one Claude Managed Agents session runs a workflow in which several agents turn documents into a markdown wiki kept in a memory store. The default models divide the work. Claude Haiku 5.5 powers the agents that read, while Claude Sonnet 5.5 powers the lead agent and the raw-documents baseline, and the run recorded in the notebook used exactly these defaults.

The agents write straight onto shared pages, such as the entity page for the main company in the deal. Two limits follow from gathering material in this way.

The first is lost content. With several writers on one page, an agent sometimes overwrites what another has filed. According to the quickstart's README, about 5% of the lines filed to the busiest entity page lose content. The authors keep the design deliberately: "We accept that because a shared page brings figures from different documents together, where agents can flag disagreements." Keeping conflicts between documents visible as conflicts is one of the stated aims of the wiki.

The second is size. The README notes that a file in the store is capped at 100 KB. On a larger corpus, two files reach the cap sooner: the main company's entity page and the red-flags file, which is named `escalations.md`. The remedy is to split them into linked files.